**Q: Our security team keeps every KMS key in one central AWS account. Will one of those work as the encryption key for a Claude Platform on AWS workspace?**

Only if the workspace is in that same account. A customer-managed encryption key (CMEK) on Claude Platform on AWS has to meet four conditions on its state and location:

1. It is enabled.
2. It is a single-Region key.
3. It is in the same AWS account as the workspace.
4. It is in the same region as the workspace.

A key held in a different account fails the third condition, so attaching it fails. Check all four before you try, since Claude Platform on AWS has no **Verify** step and reports the problem only at attach time.